**Safeguards data with and without External Storage**

Data kept by Anthropic's safeguards systems for a Workspace can land in Anthropic's storage, in a cloud provider's storage when running on that provider's platform, or in External Storage. The first two cases involve no External Storage and share one label, `internal`. The third is labelled `external`, with `external_storage_id` identifying the storage. Both labels belong to `inference_data_privacy.safeguards_storage` on the Anthropic Terraform provider's `anthropic_beta_workspace` data source, which needs the `efs-2026-10-01` beta value.

```hcl
data "anthropic_beta_workspace" "ws" {
  workspace_id = var.workspace_id
  betas        = ["efs-2026-10-01"]
}

locals {
  internal = data.anthropic_beta_workspace.ws.inference_data_privacy.safeguards_storage.internal
}
```